# How to Build a Button-Driven Zoom Chatbot Flow

These steps follow the team-chat skill of the partner-built Zoom plugin, found in Anthropic's knowledge-work-plugins GitHub repository. They apply to workflows on the Zoom Chatbot API that take more than one interaction to finish.

**Plan for the two pitfalls that the skill names**

- Expect repeated deliveries. A webhook is an event notification sent to your application, and the skill warns that the same one can arrive more than once. If an event ID is available, use it to de-duplicate, so that a second delivery of an event is not treated as a new event.
- Keep personally identifiable information (PII) out of your logs. The skill lists storing PII in logs as something to avoid.

**Build the loop**

1. Open the workflow by sending the step 1 card, a message with buttons for the user to click.
2. Handle the click by updating your stored state, the saved record of the workflow's progress, and then respond with the step 2 card.
3. Keep repeating that handling, one state update and one new card per click, until the workflow is complete.

**Review the result**

Three questions check an implementation against the skill's guidance. Does each click both change the stored state and produce the next card? Is a webhook that arrives twice with the same event ID processed only once? Are the logs free of PII?